A support lead at a tutoring company collects complaints about the firm's Zoom integration. One ticket quotes an error about an expired token, another shows a message about missing permissions, and a third teacher says the feature works for a colleague but never for her. He wonders whether these are three separate bugs.

The Token and Scope Troubleshooting guide in the Zoom plugin, a partner-built Claude plugin in Anthropic's knowledge-work-plugins repository, treats all of them as one family. It lists four typical symptoms of token and scope problems:

- `Invalid access token`
- `Access token is expired`
- `does not contain scopes:[...]`
- "works for me but not for other users/accounts"

His three tickets match the second, third and fourth items. He can therefore send them to the developers as a single token and scope investigation, run through the guide's triage checklist.